**I heard strict mode only handles a single tool, so I was going to send flights and hotels as separate requests. Necessary?**

No. Strict tool use works with several tools in one Claude API request, which suits reliable multistep agents. Set `"strict": True` on each definition, as in this Python SDK call:

```python
client = Anthropic()
response = client.messages.create(
    model="claude-opus-5-6",
    max_tokens=1024,
    messages=[
        {
            "role": "user",
            "content": "Plan a trip from Chicago to Rome for 3 people, departing June 1, 2026",
        }
    ],
    tools=[
        {
            "name": "search_flights",
            "strict": True,
            "input_schema": {
                "type": "object",
                "properties": {
                    "origin": {"type": "string"},
                    "destination": {"type": "string"},
                    "departure_date": {"type": "string", "format": "date"},
                    "travelers": {"type": "integer", "enum": [1, 2, 3, 4, 5, 6]},
                },
                "required": ["origin", "destination", "departure_date"],
                "additionalProperties": False,
            },
        },
        {
            "name": "search_hotels",
            "strict": True,
            "input_schema": {
                "type": "object",
                "properties": {
                    "city": {"type": "string"},
                    "check_in": {"type": "string", "format": "date"},
                    "guests": {"type": "integer", "enum": [1, 2, 3, 4]},
                },
                "required": ["city", "check_in"],
                "additionalProperties": False,
            },
        },
    ],
)
```

`travelers` (1 to 6) and `guests` (1 to 4) are optional, and neither tool accepts extra properties. The inputs are guaranteed to match when the stop reason is `tool_use`.